**Teleporting and upstream branches in Claude Code 2.0.41**

Teleporting a session from the web began setting the upstream branch automatically in Claude Code 2.0.41, released on November 14, 2025. Web-to-CLI teleport itself had been supported since version 2.0.24 on October 20, 2025. Version 2.0.41 included a second git-related change, which allowed more safe git commands to run without approval.